# Five mistaken beliefs about Linked billing limits

Linked billing, available on the Claude API as part of the Claude Platform OAuth beta, lets an app bill requests to a customer's Claude organization. Teams building on it can easily get these points wrong.

**"The limit on the approval page is the organization's limit."** The approval page's monthly spend limit is the app's spend cap, which bounds only what that app can bill per month. The organization's **Monthly spend limit** lives under Spend limits, covers all of its usage, and may be lower than the app's cap.

**"The default cap is shared among apps."** Each linked app lacking its own cap receives the full default amount.

**"Removing an app's cap always makes it unlimited."** That holds only when the customer has no default cap. With one, the app moves onto the default.

**"Spend can never pass the cap."** The request that crosses the cap still gets served, and running requests complete. Heavy concurrency makes the overshoot larger.

**"`linked_organization_spend_limit_reached` means our cap was hit."** Three conditions share that error: the app's cap, the organization's limit, and a lack of credit that can pay. Nothing in the error tells them apart, and the app can see neither the customer's cap nor how much of it is used. An in-product message should therefore list all three checks, for example:

> We couldn't bill this request to your Claude organization. Please check your spend cap for this app, your organization's Monthly spend limit, and your credit.